Priya owns a small dental supply shop. She has just one tool connected to Claude and wonders whether that is enough to get her monthly figures delivered regularly, and what she should even say to ask for them.

One connection is enough for the report-pack skill in Anthropic's Small Business plugin. It runs on any single connected data source, and it can also run entirely from an uploaded CSV or XLSX file.

She needs no special command either. The skill is meant for owners asking for their report pack or their weekly or monthly numbers, and its description lists phrases like these:

- "send me the usual report"
- "run my report pack"
- "set this up to come every Monday"
- "I want these numbers on a schedule"

Priya can phrase her request in any of those ways.